**Q: I found `unknown_error` in the deployment's pause reason and wanted to dig into it from Terraform. Is there a message or some detail field underneath?**

A: The documented schema shows none. In the Anthropic Terraform provider's `anthropic_beta_deployment` data source, `paused_reason.error.error` holds the failed run's error for a paused Claude Managed Agents deployment, and it has 14 variants. None of the 14 lists any nested attributes. That applies to `unknown_error`, to `agent_archived_error` and to all the rest: each has a nested schema entry with no fields in it. The documented paths end at the variant name, as in `paused_reason.error.error.unknown_error`.